`Failed to start OAuth callback server: Failed to start server. Is port 0 in use?` is an example of the message Claude Code showed before v2.1.305 when it couldn't open the local port on `127.0.0.1` that receives the browser's sign-in result. On those versions the sign-in stopped immediately and showed no URL to sign in at. If you run such a version, update Claude Code and sign in again, or use a token or API key instead of the browser.